**No inbound firewall rules, only outbound connections. So putting our MCP servers behind a Claude Enterprise MCP tunnel settles the security question, correct?**

Not entirely. You're right that the tunnel stack needs no inbound firewall rules, only DNS and a set of outbound connections. But the security model for MCP tunnels in Claude Enterprise has two halves: what a tunnel protects, and what remains. A tunnel alone is therefore not complete protection.

One concrete exposure depends on your network design. If a forward proxy intercepts TLS and you let it inspect all of the stack's connections, that proxy can read both tokens, the connect token and the setup token, and send its own requests to your MCP servers. Review both halves of the security model before signing off.